**Q: Our custom session store for the Claude Agent SDK (TypeScript) passes the conformance tests, so it's production-ready, right?**

Passing tells you the adapter is correct. It does not tell you it is resilient. The suite in `examples/session-stores/shared/conformance.ts` checks 14 behavioral contracts that a `SessionStore`, the SDK's interface for external transcript storage, has to satisfy. The reference S3, Redis and Postgres adapters all pass it, and it is the right tool for validating an adapter that you copied or wrote yourself. It runs under bun:test, Vitest, Jest or node:test, because you pass in your runner's `test` function.

Behavior under load is outside what it proves. Before going to production, load-test the adapter at the throughput you expect.